Which workspace does a Claude API client name when its key is not tied to a single one? In the Anthropic Python SDK, the developer answers that at construction time by giving the client a header whose value is the workspace ID, shown here as the placeholder `wrkspc_...`. The header is called `anthropic-workspace-id`, and it goes into the `default_headers` dictionary:

```python
client = anthropic.Anthropic(default_headers={"anthropic-workspace-id": "wrkspc_..."})
```